The `id` field of a group returned by the Claude API's List Compliance Groups endpoint (`GET /v1/compliance/groups`) is the group identifier. It is a string in the form of a tagged ID, and `rbac_group_012rppKaSVsmTo6NqRDXQXNF` is an example value. The field appears in each group object in the response's `data` array, separately from the group's `name`.